**Review checklist for a finished S&P Global earnings preview**

Before circulating a report produced from report-template.md in the S&P Global plugin's earnings-preview-beta skill, a reviewer can compare it with what the template specifies.

**Disclaimer.** Does "Analysis is AI-generated — please confirm all outputs" appear at the top of page 1 and again at the top of the appendix?

**Thesis.** Is the page 1 executive thesis 2-3 short paragraphs plus bullets? The bullets should address EPS versus consensus, revenue versus consensus, guidance, the key sub-headline metric, the catalyst that would move the stock post-print, and what bulls and bears disagree on.

**Quotes.** Are 3-4 management quotes set as blockquotes inside the thesis, each naming the speaker and earnings call? A standalone "Key Management Quotes" section breaks the template's instruction.

**Page 2 lists.** Does Key Metrics Beyond Headline EPS have 3-5 items with specific numbers? Are there 3-5 forward-looking Themes to Watch, none longer than two sentences? Does Recent News & Developments hold 3-5 material items from the last 60 days, each with a one-line impact note and credited to Kensho?

**Market figures.** Are Figures 5-8 present and sourced to S&P Capital IQ? They are the one-year stock price with earnings dates, one-year performance against competitors indexed to 100, LTM (last twelve months) P/E against competitors, and the Competitor Comparison table. That table needs ticker, company, market cap ($B), LTM P/E, NTM (next twelve months) P/E, YTD % and 1-Yr %, with the subject company in a `highlight-row` row.